Suppose someone needs a wireframe, or a deck of slides, and wants to change the result by hand once Claude has made it. They can ask Claude for the piece and then make their edits directly in the artifact that holds Claude's output. In Claude Desktop on third-party (3P), this ask-then-edit workflow comes from the features called Design and Slides.